The tier 1 report, produced by a script that loads every case of a Claude API eval (a scored test suite), has five parts:

1. The rate of exact duplicates and near duplicates.
2. The balance across labels or categories.
3. The length distributions of prompts and of expected answers.
4. Schema validity, with counts of missing fields.
5. Rows that are obviously malformed.

Because the script covers the full set of cases, each figure describes the whole eval and not a sample of it.